**An expired or revoked login token and Remote Control**

If the login token that Claude Code saved for your claude.ai account expires or gets revoked, claude.ai stops accepting it. Claude Code relies on that token to obtain and renew the short-lived credentials for Remote Control, so the connection ends and you need `/login` to sign in again. Since v2.1.225, the `Remote Control disconnected` line in the transcript labels this situation with one of two phrases: `Claude.ai login expired` or `Claude.ai login was rejected`.